On a throwaway Linux test machine, Sven lets a restricted job write anywhere. Yet hard-linking a file from the temp folder into his home folder fails with "Invalid cross-device link".

With `allowWrite: ["/"]`, Anthropic Sandbox Runtime (srt) pins every ancestor of a protected path, making it a mountpoint that cannot be renamed or removed. Other allowed write roots are included: given `allowWrite: ["/", "/work"]` and a protected path inside `/work`, `mv /work /work.bak` fails with `EBUSY`.

The pins stop below the top-level directory, which is bound writable over them and becomes the one new filesystem boundary. So `mv` or `ln` between two top-level directories, such as `/tmp` and `/home`, meets `EXDEV`, as on any host where they are separate filesystems. `mv` recovers by copying; `ln` and a raw `rename(2)` do not.